**We run three self-hosted Claude Managed Agents environments on one GKE cluster. Does a single chart upgrade switch them all to Agent Sandbox `v1beta1`?**

Each one is switched separately. The third step of the move from `v1alpha1` deletes the warm pools, upgrades the sandbox chart, and restarts the dispatcher (which gives each session its sandbox pod) and any egress gateway. Work from the top directory of your server's release archive:

```bash
kubectl -n cma delete sandboxwarmpools --all
helm upgrade cma kubernetes/chart --namespace cma -f cma-values.yaml --wait
kubectl -n cma rollout restart deployment
```

Those commands show the namespace `cma`, the Helm release `cma` and the file `cma-values.yaml`. Substitute each environment's own namespace, Helm release, values files and `--set` options. Continue only after the upgrade succeeds.